**No need to quit when the phone link doesn't come back**

Ten minutes before leaving for the bus, Ravi, a QA engineer, resumed a test-writing conversation and saw "Couldn't reconnect to your Remote Control session". He was about to close everything, assuming the session was unusable.

Closing isn't necessary. Remote Control is the Claude Code feature that connects a local session to claude.ai/code or the Claude mobile app, and the local session keeps running without it in the meantime. The failure may be temporary, for example a network interruption or a server error. Ravi has two ways forward.

To retry the connection, he types this in the session:

```text
/remote-control
```

To create a new Remote Control session instead, he starts a new session from the shell:

```bash
claude --remote-control
```